After restarting mid-conversation, a podcast show-notes generator exits immediately, because it finds an old "idle" entry from the first request even though a second request is under way.

The Claude Managed Agents reference custom tool loop in TypeScript (`@anthropic-ai/sdk` 1.19.0 or later, beta namespace) keeps a `done` flag that later events can reverse:

```typescript
case "session.status_idle":
  done = event.stop_reason.type !== "requires_action";
  if (done) calls.clear();
  break;
case "session.status_running":
case "user.message":
case "user.define_outcome":
  done = false;
  break;
case "session.status_terminated":
case "session.deleted":
  calls.clear();
  break;
```

These cases sit in a `switch (event.type)`, and `calls` holds pending tool calls. An idle session finishes the turn only when its stop reason isn't `requires_action`. A running status, a new message or a defined outcome sets `done` back to false. Pending calls are cleared when the turn is done, and also when the session is terminated or deleted.